A quick console report for an ended Claude API message batch can show, for each request that succeeded, its label and why its message stopped. The lines may appear in any order, which is why each starts with the request's ID. In the Claude PHP SDK the label is `$entry->customID`, the stop reason is `$entry->result->message->stopReason`, and the entries come from `resultsStream()`.

```php
foreach ($client->messages->batches->resultsStream($batch->id) as $entry) {
    if ($entry->result->type === 'succeeded') {  // skips errored, canceled, expired
        echo $entry->customID, ': ', $entry->result->message->stopReason, "\n";
    }
}
```